Margins are thin at an invoice-reconciliation startup, so the founder's instinct is to build the agent on whichever Claude model has the lowest token price and never revisit the choice.

The recommended order for agents on Claude Platform runs the other way. Start with Claude Opus 5.6 for most workloads. Then try a lower effort level, or move to a lower-cost model: Claude Sonnet 5.6 or Claude Haiku 5.5. Claude Opus 5.6 costs $4 per million input tokens and $20 per million output tokens, while Claude Sonnet 5.6 costs $2 and $10.

The figure to compare is cost per completed task, not price per token. For this product, that means running the same set of invoices through each setup, adding up the spend, and dividing by the number that were actually reconciled.